Multilingual input and output, part of Claude's multilingual support on Claude Platform, means that Claude can read text in most world languages that use standard Unicode characters and can write its response in those languages as well. Performance is uneven across them. Widely spoken languages are where capabilities are particularly strong. Languages with fewer digital resources are not left out, since Claude maintains meaningful capabilities in them too. The feature is available on every Claude model, including Claude Opus 5.6 and Claude Haiku 5.5.